**Troubleshooting: a Claude Managed Agents session with async tools stays `running` and a call is never answered**

*Symptom.* The session was created with `async_tools={"type": "enabled"}`, which lets the agent work while tool calls run. A custom tool call or an approval sits unanswered, and the session shows `running`.

*Cause 1: the client waits for an idle.* While any other work can continue, an async-tools session does not go idle, so `session.status_idle` may never be emitted for the waiting call. Move the handling to the point where the tool-use event arrives.

*Cause 2: the client listens only to webhooks.* The `session.status_idled` webhook has the same gap as the idle event and might never fire for this call. Keep a stream open alongside the webhooks, or list the events of `running` sessions as well.

*Cause 3: the client is batching.* Code that expects more calls before it replies can stall, since the server may hold a call back until earlier ones have answers. Reply to each call without waiting for others. Replies are valid during `running` and in any order.

*Cause 4: the stream ended and the client took that as the end of the turn.* Streams can drop. The server can also close one without an error after several minutes with no event, for example during a single long call. A closed stream does not show that the turn finished. Reconnect until the turn is over, and read the session's event history to pick up the events that arrived while you were disconnected.